Printing a value and failing on it are separate jobs in a Claude API prompt-caching test. Four usage meters appear for both of the test's identical requests, yet the non-zero exit depends on a single number: the cache reads of request two, reported in `cache_read_input_tokens`. A zero there ends the script with a failure code, while `input_tokens`, `cache_creation_input_tokens` and `output_tokens` are displayed without serving as the trigger. This is the behavior of the cache probe, a scratch script whose requests use real, billed tokens.